**Q: We gave everyone access to Claude, but I'm one admin and can't show finance, sales, and support how it fits their daily work. How do I get people in those teams to pick it up?**

Claude Academy recommends recruiting champions in each department. A champion is a member of the team who models real workflows with Claude and drives adoption from inside that team. In your case, that means finding champions in finance, in sales, and in support, each demonstrating Claude on work their colleagues recognize. The "Set up and govern Claude" page on Claude Academy lists this step as "Identify and enable champions" and links to material for building your program.